Whether each MakeBox plugin for GoHighLevel needs its own plan is a question that one listing in the Claude marketplace answers: a single MakeBox plan covers every MakeBox tool and every MakeBox plugin for GoHighLevel. The claim appears on the listing for the MakeBox plugin Lead Follow-Up for GoHighLevel.